The MCP Enterprise Interest Group accepts problem statements and use cases about enterprise deployments of the Model Context Protocol asynchronously. Participants contribute them through GitHub Discussions or Discord threads. The group then reviews these contributions during its monthly meetings, which are 60-minute Working Sessions.